A loan processor receives files in assorted formats, and the same figure often sits under a different heading in each one. She doubts that automation could cope, and asks how a bank that uses it moves a file from inbox to system.

Anthropic's MVB Bank case study describes the sequence at MVB Bank. A document-reading "digital worker," a reusable automation built on Claude, takes a loan file in any digital format. It finds the information the process needs, even when the document labels it differently. If its confidence falls below a threshold set through testing, a person checks the result before anything moves. A robotic process automation (RPA) worker, which handles the routine entry step, then enters the data into the bank's system. Finally, a person reviews the output. People appear at two points: for low-confidence readings, and at the end.